The website of a small hotel group runs on PHP, its billing service on Java, and its night staff prefer a terminal. All three need to add, change and read the notes that the concierge agent keeps between guest conversations, and nobody wants to hand-write HTTP requests.

The notes are memories in a Claude Managed Agents memory store, which is in beta. Each environment has its own create, update and retrieve calls:

- PHP: `$client->beta->memoryStores->memories->create()`, `->update()`, `->retrieve()`
- Java: `client.beta().memoryStores().memories().create()`, `.update()`, `.retrieve()`
- Rust: `client.beta().memory_stores().memories().create()`, `.update()`, `.retrieve()`
- `ant` CLI: `ant beta:memory-stores:memories create`, `ant beta:memory-stores:memories update`, `ant beta:memory-stores:memories retrieve`

Java and Rust both chain method calls, with `memoryStores()` in Java and `memory_stores()` in Rust. Create adds a memory at a path without overwriting, update modifies one by ID, and retrieve returns its full content.